Every team at Ilya's company insists that its own agent is special and must stay separate. As the architect, he needs a test that replaces opinion with evidence.

The audit in Anthropic's single-agent-loop-kit says a subagent earns its own context only if one of three things is true, and each must be checked and backed by the number or code line that shows it:

1. **Context.** It reads far more than the main agent needs afterwards.
2. **Parallel or independent work.** Several fresh contexts explore separately for thoroughness, or one checks another's work without seeing how it was produced.
3. **Tool overload or conflict that skills cannot fix.** The main agent measurably picks the wrong tools with everything loaded, or the instructions truly contradict each other.

Ilya can ask each team which case applies and for its figure or line.